**As tenant admin, how do I stop individual organizations from dropping out of our cross-organization usage reports?**

Lock the setting at the tenant level. In the Claude for Government tenant admin portal, open the tenant **Config** page, choose **Must use this value** for **Tenant usage keys** with the setting on, and save.

Tenant usage keys (beta) let a script read usage and estimated cost across a tenant's organizations through the Analytics API. Without the lock, an organization can be excluded by what it saves on its own Config page, and a request that covers an excluded organization returns a 400 error. With **Tenant usage keys** locked on, the keys read every organization in the tenant.